**Inspecting and fixing stored dashboard data from outside the chat**

While debugging, Hana opens the database by hand to see what her email assistant saved for its dashboards. She would rather fetch a record, correct it and list everything with ordinary web requests.

In the design for the email agent demo in `anthropics/claude-agent-sdk-demos`, that saved data is called UI state: structured data kept in the database under a state ID. The demo's UI State and Components Specification, which is a design spec and not proof of shipped behavior, exposes it through three HTTP endpoints:

```
GET  /api/ui-state/:stateId - Get UI state by ID
PUT  /api/ui-state/:stateId - Set/update UI state
GET  /api/ui-states - List all UI states
```

To read the task board, Hana would call `GET /api/ui-state/task_board`, and a `PUT` to the same path sets or updates it. The listing path is plural, `/api/ui-states`, while the two per-ID paths use the singular `ui-state`.